`taskSessionRetentionDays`, whose older name is `coworkSessionRetentionDays`, took over deleting new conversations on a further group of computers in Claude Desktop v20.3155.1 (2026-12-24). For third-party (3P) deployments, that release added tasks, without a shell, on most computers that can't run Claude's virtual machine, and scheduled tasks began to run there. Because new conversations on those computers became tasks, `chatSessionRetentionDays` no longer deleted them.